Exit code 2 is all that a museum's developer sees when her new eval for a Claude audio-guide script writer runs for the first time. An AI coding agent built the runner from the Claude API skill's `runner-scaffold.mjs`, and she suspects it made a mistake.

This exit is expected. The scaffold includes a harness-integrity gate, a check based on a sha recorded over the runner's files, and the first run exits with code 2 until the runner has been run once with `--approve-harness`. That run records the sha. The flag belongs to the human user: the agent that assembled the eval must not pass it, even to get the run moving. So the developer runs the runner herself with `node` or `bun`, adds `--approve-harness` once, and the eval can proceed.